`docket-reader` is one of three isolated tiers in the `docket-watcher` Claude Managed Agent template, part of Anthropic's anthropics/claude-for-legal repository. It is the only tier that touches court filings, which the template regards as untrusted input. Its tools are limited to `Read` and `Grep`, and its connectors, trellis and courtlistener, are read-only. What it returns is JSON that is length-capped and schema-validated.